**Q: Where's the indicator that our org actually has EFS now? I've been clicking around the Console with no luck.**

It's a button. In the Claude Console, first select the organization that carries your customers' traffic. Then open the Programs page at platform.claude.com/settings/programs and find **Enterprise Frontier Safeguards**. A **Configure** button on it means the organization has access to Enterprise Frontier Safeguards (EFS).

The button may not be there right away, so give it a few minutes and reload the page. If **Configure** still doesn't show, look into the cases that need another step before continuing. An organization that has or once had EFS only for its own use also needs Anthropic's confirmation that it can offer EFS to customers.